Negative test queries for an Agent Skill, the prompts that should not trigger it, can be weak or strong. For a CSV analysis skill, `"Write a fibonacci function"` is weak because it is obviously irrelevant, and `"What's the weather today?"` is weak because it has no keyword overlap. Strong negatives are near-misses. `"I need to update the formulas in my Excel budget spreadsheet"` shares spreadsheet and data concepts but needs Excel editing. `"can you write a python script that reads a csv and uploads each row to our postgres database"` involves CSV, but the task is database ETL, not analysis.